The 4-series models supported by Claude Managed Agents (beta), the managed infrastructure for running agents on Claude Platform, number six. Four are Opus models: `claude-opus-4-8`, `claude-opus-4-7`, `claude-opus-4-6` and `claude-opus-4-5-20251101`. One is a Sonnet model, `claude-sonnet-4-6`. One is a Haiku model, `claude-haiku-4-5-20251001`. Two of the six IDs end in a date suffix, and that suffix is part of the listed ID.